Finding a negated or hypothetical mention in a clinical note is usually not where the extracting model goes wrong, according to Anthropic's clinical-note-extract skill; the error lies in reporting the mention under the wrong polarity. The fix is therefore about labels: a fixed assertion taxonomy, set out in `assertion-classes.md`, that forces the distinction to be made. The skill's `failure-modes.md` calls the error assertion flattening and lists it as failure mode 5.